In Anthropic's Small Business plugin, the contract-review skill tells Claude to treat absent-but-standard clauses as red flags and to label them explicitly "Missing." Analyzing only the clauses that are present is the Bad pattern in the skill's gotchas file. In that example the contract has no liability cap, Claude never mentions it, and the user signs thinking that liability is limited when it isn't.